Voice calls in Claude Code let you talk to Claude during a coding session. The feature is in beta on Pro, Max, Ultra and Team plans, and it runs on the web, in Claude Desktop and on Claude Mobile (iOS and Android). During a call, Claude answers out loud and passes your requests to the session. Permission prompts and plan approvals are not handled by speech; they still appear on screen for you to answer.